**Worked example: shipping a streaming helper in the `anthropic` gem**

Suppose a contributor adds a user-facing streaming helper to anthropics/anthropic-sdk-ruby, the official Ruby SDK for the Claude API. Much of that SDK is generated from the OpenAPI spec, but streaming is among the hand-written helpers in `lib/anthropic/helpers/**`, next to tools, input schemas and platform clients. The new code goes there.

According to the repository's CLAUDE.md, new user-facing helpers usually come with an example. Examples are executable scripts that are linted and type-checked with everything else, and this one opens as follows:

```ruby
#!/usr/bin/env ruby
# frozen_string_literal: true
# typed: strong

require_relative "../lib/anthropic"
```

The `# typed:` line is the sigil that sets the level at which the Sorbet type checker examines the file, and it should match neighbouring examples of the same kind. Client and streaming examples are `typed: strong`, so that value applies here. A tool runner example would be `typed: true`. The other `BaseModel`/`BaseTool` DSL examples (tools, structured output, input schemas) can't type-check today and stay `typed: false` or carry no sigil, in which case Sorbet checks little beyond syntax and constant names.

With the example written, the contributor runs `srb typecheck --dir examples`. This is the Sorbet step of lint, which also includes rubocop and `steep check` for RBS. A bare `bundle exec srb tc` would skip `examples/` entirely, which has previously produced results that were green locally and red in CI.

Documentation comes last. The contributor adds a `helpers.md` section and uses a current public model id, as the neighbouring examples do. Any further user documentation lives outside the repository, so the pull request says what needs documenting.